**Am I right that `doceditor-integration` is the ONLYOFFICE Developer Tools skill for starting a Document Editor demo from an empty folder?**

Correct. The `doceditor-integration` skill, part of the ONLYOFFICE Developer Tools plugin in the Claude marketplace, provides guidance for generating an entire ONLYOFFICE Document Editor sample or demo integration from scratch. It applies to v8.2.0+. Among the topics it handles are project scaffolding and the decision between a reusable backend and a sample UI. It differs from the `doceditor` skill in the same plugin, which concentrates on the editor's own API contract, such as embedding via `DocsAPI.DocEditor`.